**A thread's model picker and per-task model requests**

The model picker inside a thread changes the model for a thread that is already running in a Claude Code project. A thread is the session Claude starts for a task, and new ones take their model from the **Threads** setting in **Project settings > General**. When you want just one task handled by a different model, ask for it in the task itself, for example by writing "Do this task with a smaller model". Projects are in public beta on Pro, Max, Ultra, Team, and Enterprise plans.